Claude Tag, working in a Slack channel, reads the custom instructions of the channel's scope chain, meaning the **Slack**, workspace and channel texts concatenated. It also reads the instructions of each bundle that applies there, a bundle being a set of access such as credentials, repositories and plugins. The `CLAUDE.md` of any repository it clones is read as well. A channel's instructions stay with that channel: Claude doesn't read them in another channel or in a DM.